Pratham, one of the world's largest education nonprofits, and Anthropic were exploring two further directions for their partnership, according to Anthropic's customer story on Pratham. The first was educational digital public infrastructure, including knowledge graphs. The second was geographic expansion to Kenya, Rwanda, and communities across the Global South. The story described both as matters under exploration by the two organizations.